Aisha builds a dashboard that reads her coding agent's machine-readable output while it runs unattended. Two things were missing from her view: why a tool server she had configured never appeared, and what the helpers of helpers were saying.

Claude Code 2.1.219 made two additions to headless stream-json output that cover both gaps. The init event gained `mcp_server_errors`, which lists the `--mcp-config` entries that config validation skipped. Someone running in a terminal sees a startup warning instead.

The second addition is nested subagent forwarding. When `--forward-subagent-text` is set, subagents spawned at depth 2 and deeper now appear in the stream. Each is keyed by the `tool_use` id of the Agent call that spawned it, which gives Aisha's dashboard a way to attach nested output to its parent.